Launching a stream command and having it connected are two different moments. With Anthropic's `ant` CLI, a script can start `ant beta:sessions:events stream` for a Claude Managed Agents session (beta), call `ant beta:sessions:events send` on the very next line, and still lose an event, because the send may go out before the connection is up. The stream command stays silent on connecting, so the script cannot watch for a confirmation. The interactive session loop handles this with a short fixed wait, `sleep 1`, placed just before the send.